A tax-prep startup builds a spreadsheet of its Claude message batches (grouped requests) without blocking, and must mark the file either complete or broken. The Anthropic Java SDK reports that outcome for asynchronous auto-pagination in two ways. Here `pageFuture` comes from `client.async().messages().batches().list()`.

One option is a handler whose `onComplete` checks `error.isPresent()`:

```java
pageFuture.thenAccept(page -> page.autoPager().subscribe(new AsyncStreamResponse.Handler<>() {
    @Override
    public void onNext(MessageBatch batch) {
        IO.println(batch);
    }

    @Override
    public void onComplete(Optional<Throwable> error) {
        IO.println(error.isPresent() ? "broken" : "complete");
    }
}));
```

The other chains a future after `subscribe(...)` and checks `error != null`:

```java
pageFuture.thenAccept(page -> page.autoPager()
    .subscribe(batch -> { IO.println(batch); })
    .onCompleteFuture()
    .whenComplete((unused, error) -> {
        IO.println(error != null ? "broken" : "complete");
    }));
```

The error is an `Optional<Throwable>` in the first form and a nullable value in the second.